Fewer round trips through a long history of on-machine Claude Enterprise sessions come from raising the page size above its default of 100, as far as 500, with `limit`. The walk begins at the latest `created_at` and proceeds toward older sessions, ties following a fixed server-side order, with no way to page backward. Looking for `has_more` finds nothing. The Compliance API local session list instead hands back a token to pass as `page`, and the walk ends when that token, `next_page`, is `null`.